### When `generate_tool_call_response()` may be called

`runner.generate_tool_call_response()` executes the tools requested in a turn of the beta tool runner in the Claude API's Python SDK. It is permitted for two stop reasons only, `tool_use` and `pause_turn`. Any other `stop_reason`, `max_tokens` for example, means the loop stops right there and the method is never called for that turn.

```python
message = stream.get_final_message()
if message.stop_reason in ("tool_use", "pause_turn"):
    tool_turn = runner.generate_tool_call_response()
else:
    finished = True  # leave the loop; no tools run
```